Background sync is how the SDK `EnvironmentWorker` (Python, TypeScript, Go) keeps a downloaded memory store in step with the stored copy in a Claude Managed Agents self-hosted sandbox, an environment where tools run on infrastructure you control. When a background sync fails, the worker writes the failure to its log and tells the session nothing. Mount failures, where the worker can't set up a store's directory under `/mnt/memory`, get the same treatment: they are logged and never reported to the session.